Chiara operates a Kubernetes cluster and wants her agent to hear about two things: pods changing phase and containers killed for running out of memory. She tries to request both at once and keep a single bookmark of where she left off.

In the Model Context Protocol (MCP) Events extension, defined by SEP-3415 (created 2026-10-05), a subscription covers one event name. A client that wants both `k8s.pod_phase_changed` and `k8s.oom_killed` opens two subscriptions, and each has its own cursor, the opaque server-defined value used to resume after a disconnect. Chiara's client therefore stores two cursors.

Spanning several event names with one cursor, for instance by letting `name` be an array, appears in the SEP only as an open question. It is marked wire-breaking if adopted, so Chiara should not send an array or build on that idea.